Among the plugins in the Claude marketplace on claude.com that carry the "Anthropic verified" label, one comes from a maker named system operator and deals with border and airport waits. That plugin is called Borders. Anyone checking who built it will find system operator named as the maker on its marketplace page, with Anthropic appearing in the verification mark.